**Q: I manage a support floor, not the code. After the developers switch on Zoom co-browsing, what should we be logging, and what do my agents need to learn?**

Two of the best practices in the Zoom plugin's co-browsing guide speak to your side of it. The plugin is partner-built and lives in the anthropics/knowledge-work-plugins repository on GitHub.

For session logging, the guide recommends tracking all Zoom Cobrowse sessions for compliance and logging agent actions for quality assurance.

For agent training, it recommends training support agents on privacy controls and establishing annotation best practices. Annotations are the visual aids an agent uses on the customer's page. The guide lists a pen tool for highlighting form fields, a rectangle for marking important sections and a pointer for directing attention to specific elements.